`textChunkLimit` and `chunkMode` control how the Telegram plugin for Claude Code splits long replies, and both are keys in its `access.json`. `textChunkLimit` is the split threshold, 4096 in the example config, and it exists because Telegram rejects messages over 4096 characters. `chunkMode` picks the strategy: `length` cuts at the limit, while `newline` prefers paragraph boundaries.

```jsonc
"textChunkLimit": 4096,
"chunkMode": "newline"
```